A school district's purchasing agent on the Claude API compares supplier quotes, and some runs keep requesting one more quote forever. The developer added a counter that kills the loop, and now those runs end with a blank report.

The counter is a cap on calls per task: a crude stop, enforced by application code and invisible to the model. Its companion is a last-call message. On the turn before the cap, the code tells the model that its next call is its last, so it writes a recommendation rather than being cut off. The message goes in as a new message, or at the end of each of that turn's tool results.

The cap belongs above what healthy runs need, checked on an eval. Check the target model first, because some models read harness text inside or straight after a tool result as a possible prompt injection.